**Q: Is global routing on Bedrock limited to the newest Claude releases, or do Opus 4.8 and Fable 5 get it too?**

Both get it. The global endpoint of Claude in Amazon Bedrock (`bedrock-mantle`), which routes dynamically across all available regions at no pricing premium, is available for ten models:

- **Fable:** Claude Fable 5.1 and Claude Fable 5
- **Opus:** Claude Opus 5.5, Claude Opus 5, Claude Opus 4.8 and Claude Opus 4.7
- **Sonnet:** Claude Sonnet 5.5 and Claude Sonnet 5
- **Haiku:** Claude Haiku 5.5 and Claude Haiku 4.5

Claude Mythos 5.1 and Claude Mythos 5 are not among the ten. Model access is a separate matter: Amazon Bedrock sets access criteria for each Claude model individually.